A value like `req_018EeWyXxfu5pfWkrYcMdjWG` is a request ID, delivered by the Claude API in the `request-id` response header. Include it whenever you report a request to Anthropic. With the Anthropic TypeScript SDK, most methods copy it onto the top-level object they return. You will not find it on a nested object such as a content block, nor on a message assembled from a stream. The property to log is `_request_id`.

```typescript
const reply = await client.messages.create({
  max_tokens: 1024,
  messages: [{ role: "user", content: "Summarize this paragraph" }],
  model: "claude-opus-5-6"
});
console.log(`request ${reply._request_id}`);
```